**Q: I'm new to sales and have my first discovery meeting with a prospect coming up. What does the Common Room plugin's call-prep skill consider good preparation for it?**

The call-types guide in the Common Room plugin's call-prep skill sets the goal of a Discovery call as understanding the prospect's pain, context and fit. It lists three things to do beforehand. First, work out which signals triggered the meeting. Second, prepare open-ended questions that are tied to those signals. Third, form a hypothesis about the prospect's primary use case, drawing on Spark persona and activity data. Spark is one of the research sources, alongside RoomieAI, that the plugin's outputs are grounded in, together with Common Room's product, community and intent signals.